An operations bot for a hotel chain has accumulated a long list of tools, and its developer wants Claude to look up the right one on demand. He finds two similar type strings with the same date and cannot tell which one is the replacement for the other.

Neither is. The tool search tool, a server tool on the Claude API, comes in two variants released together: `tool_search_tool_regex_20251119` and `tool_search_tool_bm25_20251119`. They are two different search algorithms, so he chooses by algorithm and not by age.

He can also drop the date. The undated aliases `tool_search_tool_regex` and `tool_search_tool_bm25` are accepted as `type` values, and each resolves to the latest dated version of its variant. Writing the dated string names one specific version, while the alias follows whichever is newest. No beta header is needed.